**After a config cleanup on our self-hosted Claude Managed Agents server, some agents can't start sessions while others work fine. One change was turning workflows off. Related?**

Very likely. Setting `workflows.enabled` to `false` (environment variable `CMA_WORKFLOWS__ENABLED`) stops agents from starting dynamic workflow runs, and it has a second effect: any agent that has workflows can no longer start a session. Check whether the failing agents are the ones that have workflows.

The default is `true`, so removing the line or setting it back to `true` restores the earlier behavior. Restart the servers after editing the settings file. On Docker Compose, run these from the directory that holds `compose.config.yaml`:

```bash
docker compose restart cma-server
docker compose ps cma-server
```

Confirm that the second command shows `healthy`, because the restart succeeds even if the server can't start.